**Where is the text in a streamed event?**

*I'm new to both Rust and the Claude API. My streaming loop runs and I get an `event` each time, but I only want the words Claude is writing. How do I get at them?*

Call `event.text_delta()`. A text delta is an incremental piece of the response text, and in the Claude API Rust SDK this method returns it as an optional value. Because it is optional, you unwrap it with `if let Some(text)`, which runs your code only when the event has text to give:

```rust
while let Some(event) = stream.try_next().await? {
    if let Some(text) = event.text_delta() {
        print!("{text}");
    }
}
```

Here `stream` comes from `client.messages().create_stream(params).accumulate().await?`. Events with no text delta simply pass through without entering the inner block.